**Side effects of a Claude Desktop profile or policy**

An MDM profile or policy for Claude Desktop changes some device behaviors simply by being present. This holds even for a profile that leaves the local configuration in place, such as one that sets only app-behavior keys like `disableAutoUpdates` or `egressProxyUrl`. The behaviors affected include sessions in Windows Subsystem for Linux (WSL), shell commands in Code sessions, and file downloads from an SSH host or WSL. That list is not complete, since other behaviors can change too.